Copying the same four lines into two Ruby classes bothers Anders, who is building weather lookups for a roofing company's AI assistant. One class fetches alerts and the other forecasts, and both only read from the National Weather Service (NWS) API.

The Ruby weather server in the Model Context Protocol (MCP) tutorial handles this case with one shared constant. Its tools `get_alerts` and `get_forecast` both read data from an outside service, so they use identical annotations, the hints that describe a tool's behavior to the host:

```ruby
WEATHER_TOOL_ANNOTATIONS = {
  read_only_hint: true,
  destructive_hint: false,
  idempotent_hint: true,
  open_world_hint: true
}.freeze
```

Each `MCP::Tool` subclass applies the constant with one declaration:

```ruby
annotations(**WEATHER_TOOL_ANNOTATIONS)
```

All four hints are set because the `mcp` gem sends all four, with defaults suited to a tool that writes. Hosts treat them as hints, not guarantees.